# Code Review: An Introspection Verifier for a Python MCP Server

A verifier is the code that validates access tokens for a Model Context Protocol (MCP) server built with the Python or TypeScript SDK. This pull request's Python verifier checks opaque tokens through token introspection (RFC 7662), and the server sets `validate_token_resource`. Its logic, in pseudocode:

```text
1. Call the introspection endpoint; if the call fails, return None
2. If active is not true, reject the token
3. If scope lacks mcp:tools, reject the token
4. Return the token details, with resource set to the server's URL
```

**Line 1.** Raise an exception here instead of returning `None`, so that an introspection failure gives the client a `5xx`. The TypeScript equivalent is throwing an error that isn't an `OAuthError`.

**Line 2.** `active` being `true` is one of three requirements. `exp` must be in the future, and `aud` must be present and contain the expected audience, usually this server's URL. Reject the token if either field is missing. RFC 7662 makes `aud`, `scope` and `exp` optional, so please verify that the authorization server returns them and enable any it omits.

**Line 3.** Delete this step. A rejected token yields a `401`. Pass the `scope` values through to the SDK, which sends a `403` challenge for a missing scope so the client can request it.

**Line 4.** As written, nothing checks the audience. `validate_token_resource` (`expectedResource` in TypeScript) makes the SDK compare the `resource` value returned by the verifier against the server's URL, and the SDK never looks at the token's audience. Since this line supplies the server's URL unconditionally, the comparison always passes. Check `aud` first, and return `resource` only after that check succeeds.